When an iOS app using the Zoom Meeting SDK fails to join a meeting, three pieces of information should be recorded. One is which SDK version is in use. Another is the codes returned by initialization and by the join. The last is whether the meeting number and the meeting UUID have been confused with each other. This checklist is from the "Meeting SDK (iOS) Pointers" page of the partner-built Zoom plugin in Anthropic's knowledge-work-plugins GitHub repository.